**The `setup` component on Docker Compose**

`setup` writes its certificate authority (CA) and the proxy's server certificate to `data/` for a Claude Enterprise MCP tunnel, and keeps a CA it finds there. Run it on the first host from the deployment directory. With a setup token, paste the token at the prompt:

```bash
(
  printf 'Setup token: '; read -rs API_TOKEN; echo
  export API_TOKEN
  docker compose run --rm -T -e API_TOKEN setup </dev/null
)
```

If setup needs no token, as with your own CA, and you didn't get a new one, run only `docker compose run --rm -T setup`. The log ends with `init completed successfully`. Research preview tunnels need release 3.0.0 or later.